**Checking the amount and expiry of Claude plan API credits**

Subscribers on Claude Max, Ultra, or Team who want to know the amount of their monthly API credits, and when those credits expire, look in their linked Console organization. The Claude plan is never billed for that API usage. Both the amount and the expiry date of every credit are listed on the Billing page in the Claude Console.